brand-voice-guide-builder is a skill in the Brand Tone Skills - Automations.app plugin, which is listed in the Claude marketplace on claude.com. Per the listing, it creates a practical brand voice and tone style guide from four inputs: approved examples, audience needs, positioning and editorial rules. It is meant for when a team or an AI assistant needs a reusable on-brand writing standard.